**Q: Claude keeps calling `zoom` on my desktop agent though I never opted into it. I assumed extras like that were off until requested?**

It's the reverse. The computer toolset, `computer_toolset_20260801`, contains 17 member tools, and every one is enabled by default, `zoom` included. Declaring the toolset makes the whole set available to Claude. To remove a member, add the optional `configs` map to the toolset's entry in `tools` and disable it by name:

```json
{"type": "computer_toolset_20260801", "configs": {"zoom": {"enabled": false}}}
```

Members you don't mention stay on. If you decide to keep `zoom` instead, your application must answer each `zoom` call with an image in the `tool_result`, as it does for `screenshot`.